Overnight, a hotel group's housekeeping-scheduler agent rewrote its saved notes on room turnover, and a carefully built list of rules for suites is now two lines long. The developer had planned a nightly script to copy the notes elsewhere but never finished it. He wants to see what changed and get the longer list back.

The notes live in a memory store, the beta Claude Managed Agents feature that keeps text documents (memories) across sessions. Every change to a memory creates a memory version, and versions are immutable: a later write adds a new version without altering earlier ones.

That gives him two things. The versions form an audit trail of everything the agent writes, which shows how the suite rules shrank. They also provide point-in-time recovery, so the list as it stood before the overnight session can be recovered.